Marisol keeps the books for a small landscaping company, and every Friday she scrolls through a crowded Gmail inbox to pick out invoices, receipts and payment notices by hand. She wants the money-related messages marked for her so that she can find them together.

The Accounting Email Listener fits this job. It is a Python script, `accounting_email_listener.py`, in the email-agent demo of Anthropic's anthropics/claude-agent-sdk-demos repository. The listener is an automated Gmail watcher: it identifies accounting-related emails by keywords such as invoice, receipt and payment, creates a green label named 'finance', and applies that label to matching messages for easy organization. By default it runs continuously and checks for new email every 5 minutes. Before the first run, Marisol needs the Gmail API enabled in a Google Cloud Console project and an OAuth credentials file.